# Choosing between `strictAllowlist` and `allowManagedDomainsOnly` in Claude Code

Two Boolean settings under `sandbox.network` stop sandboxed commands in Claude Code from reaching hosts that aren't on the allowlist. Both default to `false`. They differ in who can set them and in whose entries count.

**Pick `strictAllowlist` to replace prompts with denials.** When it is `true`, a host outside the allowlist is denied with no approval prompt. When it is `false`, the permission mode determines whether Claude Code allows, asks about, or refuses that host, unless a setting such as `allowManagedDomainsOnly` refuses it first. The allowlist here is `allowedDomains` plus the domains from allow rules that apply to the sandbox. A repository's allowlist entries and auto mode's per-command allowed domains are ignored while the key is on. Claude Code reads it from user settings, managed settings, and `--settings`, so a developer can enable it alone. A repository can't switch it either way, and one honored source setting it to `true` keeps it on.

**Pick `allowManagedDomainsOnly` when the organization decides the list.** It goes only in managed settings, the configuration an organization deploys. With `true`, the sandbox honors managed allow entries alone, such as `allowedDomains` and `WebFetch(domain:...)` allow rules, and blocks any other domain automatically. Claude Code also ignores some repository settings and auto mode's per-command allowed domains, and only managed settings can set a sandbox proxy port. With `false`, domains from other settings files can merge into the allowlist.

**With both set,** the allowlist that `strictAllowlist` enforces is the managed entries only.

In-process tools such as `WebFetch` keep following their permission rules under `strictAllowlist`. By default, `WebFetch` doesn't read `allowManagedDomainsOnly` either.